**I've built agents for a while, and getting the model to do the task is rarely where I get stuck. What did AirOps see as the hard part of putting agents into content marketing?**

The description of AirOps' Code w/ Claude 2026 session, "How AirOps chases friction to build AI products with Claude," starts from a similar position. It says that "Claude solved execution," but that shipping agents into a specialized professional workflow like content marketing surfaces two harder problems. One is fit: making agents fit the workflow that marketers already run. The other is quality: engineering a harness, meaning the system built around the model, that clears the enterprise quality bar. This framing is the session description's own claim.